**How many scopes, and how long an account identifier**

An agent in Claude Managed Agents that authenticates with a workload authorization grant (beta) can request up to 16 OAuth scope values in a string of up to 512 characters. Scopes reserved by Anthropic aren't allowed. An account identifier such as `acme-prod` can run to 256 printable ASCII characters, and a value like `acme prod` is invalid because of the space. On the `wag` credential, the first set of limits belongs to `scope` and the second to `aud_tenant`.